**`/schedules/{id}/overrides` in the PagerDuty REST API**

`GET/POST /schedules/{id}/overrides` manages the overrides on a PagerDuty schedule. A POST sends a list of overrides, each with a `start`, an `end` and a `user`:

```
{"overrides":[{"start","end","user":{"id","type":"user_reference"}}]}
```

For GET, `since` and `until` are required, and `editable` and `overflow` are also accepted. An override is removed with `DELETE /schedules/{id}/overrides/{oid}`. These details come from the endpoint reference of the pagerduty-api skill, part of Anthropic's claude-tag-plugins repository.